The Executive Summary in the portfolio-rebalance-review drift-analysis template (Anthropic's Claude for Financial Advisors plugin) runs three or four sentences. It says where the household stands against its reference, the target it is compared with, and gives the one or two differences that matter most. Each is described as within or outside that reference, never good or bad, or as "no stated reference on file". The first sentence names the reference exactly as the drift table labels it. A draft rebalance plan, if one follows, gets a clause naming the sleeves it addresses and no further detail. The summary makes no suitability call and includes nothing the tables do not support.